Leila writes the automation scripts for a game studio. Her scripts run as Claude Code hooks, commands tied to events in a session. She wants them to find the project folder, request confirmation, add context, show warnings, and be switched off entirely when she is debugging.

Claude Code added each of these across four releases. Version 1.0.58 added the `CLAUDE_PROJECT_DIR` environment variable for hook commands. Version 1.0.59 exposed PermissionDecision to hooks, including "ask", and gave the UserPromptSubmit hook support for `additionalContext` in advanced JSON output. Version 1.0.64 added a `systemMessage` field to hook JSON output for displaying warnings and context. Version 1.0.68 added the `disableAllHooks` setting.

Leila's list maps in order onto `CLAUDE_PROJECT_DIR`, the "ask" decision, `additionalContext`, `systemMessage` and `disableAllHooks`. On version 1.0.68 or later, all five are available to her.